`stream.text_stream`, available from `client.messages.stream()` in the Claude Python SDK, filters a streamed response automatically so that only the text content is left. It is the alternative to calling `client.messages.create` with `stream=True` and parsing the events by hand. Text alone is usually what an application needs in order to display a response to its users. Below, `client`, `model` and `messages` are the SDK client, the model name and the conversation.

```python
with client.messages.stream(
    model=model,
    max_tokens=1000,
    messages=messages
) as stream:
    for text in stream.text_stream:
        print(text, end="")
```